# Rewrite, uplift and reimagine in the code-modernization progress pane

The live progress pane of the code-modernization plugin for Claude Code handles three ways of working. Each has its own steps, its own next command and its own vocabulary.

- **Rewrite:** map, rules, brief, transform.
- **Uplift**, which stays on the same stack: delta catalog, baseline, playbook, working copy.
- **Reimagine:** spec, architecture, services.

The pane picks whichever way has the newest files. The `track` setting pins one way so the pane stays on it.

**Measuring progress.** In an uplift, each module is held against the baseline, which records what the tests did on the old runtime. A module *matches baseline* when every test that passed on the old runtime still passes and none has gone missing. It is *worse than baseline* when it has more failures than it had before. Failures already present in the baseline are not counted as worse.

**Counting verdicts.** After `/code-modernization:modernize-verify` runs, every built module carries a chip in the module list and a mark on its map tile reading `PROVEN`, `PARTLY PROVEN` or `NOT PROVEN`, following `analysis/<system>/VERIFICATION.json`. When the verdict is `PARTLY PROVEN` or `NOT PROVEN`, the module states its first reason in one line. An uplift differs in having a single verdict for the entire upgrade.

**What does not change with the track.** The pane computes no verdict itself. A script produces them and the pane only shows them, discarding any verdict that is not exactly one of those three words.